Why did one depot receive two pallets of bottled water? The restocking agent at a vending machine operator ran a single script that analyzed sales for many minutes and placed supplier orders along the way.

The script was running when the sandbox hit its time limit. Self-hosted Claude Managed Agents on Kubernetes and Docker Compose stop a sandbox after about 1 hour and continue the turn in a new one. A tool call interrupted at that moment runs again from the start, so orders already placed were placed again. There is one exception: if your client approved the call, it is not repeated and returns an error instead.

Avoid giving the agent commands that cause harm when they run twice. The ordering script should check for an existing order first, and the team should expect an error from any approved call that gets interrupted.